What a requester is allowed to spend now, and what they have already spent this period, are the numbers an admin weighs when a Claude Enterprise member asks for a higher limit. The Spend Limits API puts both on the pending request itself, which usually removes the need to look the member up separately. They appear in the request's live `spend_summary`. There is one exception for pending requests: when the summary could not be computed, `spend_summary` might come back as `null`.